Round directories, written `vN/` with N as the round number, hold the recorded results of a `/claude-api hillclimb` run that tunes a Claude-powered app against an eval. They contain files such as `results.jsonl` for per-case results and `summary.json` for the aggregate. Every number that will be reported has to land in this layout. The rule extends to held-out cases that were authored privately, together with their raw results. A run log is never acceptable as the only place where a reported figure exists.